High-resolution image input needed no opt-in when it arrived with Claude Opus 4.7 on April 16, 2026: support was automatic and required no beta header. The maximum image resolution rose from 1,568 to 2,576 pixels on the long edge, to improve performance on computer use, screenshot understanding, and document analysis. The tradeoff was token usage, since images might use up to approximately 3x more image tokens than on prior models.